Skippers radio in catch reports, and a harbor office's app has Claude Sonnet 5.5 turn the transcripts into JSON. The developer put an optional `bycatch` field at the top of the schema, expecting the model to fill the mandatory fields first and circle back to extras.

Structured outputs doesn't work that way on Claude 5.5 and earlier models. Claude writes properties in the order that the schema lists them, whether they are required or optional. It may skip an optional property, and after writing a later property it can't go back.

With the order `bycatch`, `vessel`, `weight`, a response that opens with `vessel` has already passed `bycatch` and can't include it, even when the skipper mentioned some. The request succeeds anyway. Listing `bycatch` after the required `vessel` and `weight`, or requiring it and allowing `null`, addresses the loss.